**Replacing the `anthropic-version` value from Python**

Swapping out a header that the Anthropic Python SDK sets by itself carries a risk: types might be incorrect, and the SDK might behave in unexpected or undefined ways. If a Claude API integration needs the override anyway, it can apply at two scopes. A single call takes `extra_headers`, and a whole client takes `default_headers`. `My-Custom-Value` is a placeholder.

```python
from anthropic import Anthropic

# One request
Anthropic().messages.with_raw_response.create(
    max_tokens=1024,
    messages=[{"role": "user", "content": "Hi"}],
    model="claude-opus-5-6",
    extra_headers={"anthropic-version": "My-Custom-Value"},
)

# All requests
client = Anthropic(default_headers={"anthropic-version": "My-Custom-Value"})
```